**Q: Is there a `Get` for a single compliance review notice in the Anthropic Go SDK? I only see one method and suspect my editor is hiding the rest.**

Your editor is showing everything. Compliance review notices, the resource at /v1/compliance/review/notices, have a single beta method in the Anthropic Go SDK: `client.Beta.Compliance.Review.Notices.List`. No method fetches a notice by ID.

```go
var params anthropic.BetaComplianceReviewNoticeListParams
page, err := client.Beta.Compliance.Review.Notices.List(ctx, params)
```

The call takes a context and an `anthropic.BetaComplianceReviewNoticeListParams` value, and it sends GET /v1/compliance/review/notices. It returns `*pagination.PageCursor[anthropic.BetaComplianceReviewNotice]` together with an error, so notices reach your Go code as a paginated list.